A chat in Claude can be shared, and it can also be unshared. Both actions are available to consumer users on the Free, Pro and Max plans. Anyone who wants to share a conversation, or to stop sharing one, can turn to the Anthropic Privacy Center, where the Consumers collection holds the article named "Share and unshare chats."